**So I run `claude -p` in a pipeline and sometimes my plugin just isn't there on the first prompt. What's going on?**

That is a timing issue. In non-interactive mode with the `-p` flag, Claude Code installs plugins in the background, so they may not be available yet on the first turn.

Set `CLAUDE_CODE_SYNC_PLUGIN_INSTALL` to `1` to change this. Claude Code then waits for plugin installation to complete before it sends the first query:

```bash
export CLAUDE_CODE_SYNC_PLUGIN_INSTALL=1
```

Export it in the pipeline step before your `claude -p` command. The variable is intended for non-interactive `-p` runs.